A developer building a desktop client for a video-editing studio polls a background job on a server. The status check says the job is waiting for the user, but the reply holds no question to display, and she suspects a bug.

This is the intended behavior of the persistent workflow in Model Context Protocol (MCP) proposal SEP-2322, Multi Round-Trip Requests (created 2026-02-03, status Final). That workflow uses the Tasks API for work whose state the server stores. The `tasks/get` response does not carry the input requests. It only reports the status `input_required`.

Her client must then call `tasks/result`, whose response includes the `inputRequests` field. It should build the answers and send them with `tasks/input_response`, or it may decline and cancel the task. SEP-2322 records the design as accepted, and later changes appear in the current MCP specification.